**Is there a separate endpoint or client method for memory in the Anthropic Python SDK?**

You don't need one. Enabling Claude's memory tool is an ordinary Messages call through `client.messages.create`, with the memory entry listed under `tools`:

```python
import anthropic

client = anthropic.Anthropic()

message = client.messages.create(
    model="claude-opus-5-6",
    max_tokens=2048,
    messages=[
        {
            "role": "user",
            "content": "Pick up the migration plan where we left off.",
        }
    ],
    tools=[{"type": "memory_20250818", "name": "memory"}],
)

print(message)
```

This request only makes the tool available to `claude-opus-5-6`. Because the memory tool is client-side, the reply to a request like this ends with a `tool_use` block asking for a memory operation. Your own handler has to run that operation, keeping it inside `/memories`, and send back the result.